A site reliability engineer named Kofi has set his company's proxy to collect each upstream reply in full before passing it on, and to discard the small filler messages that arrive while nothing else is being sent. Now the company wants Claude Code to use that proxy.

Both habits have to change, because the proxy will be serving as an LLM gateway, the product that forwards Claude Code's requests to a model provider. A gateway for Claude Code must stream responses. It passes server-sent events, the pieces in which a streamed response arrives, through to Claude Code as they come in, instead of buffering the whole response. The requirement includes keep-alive pings, which are the filler messages that Kofi was dropping.

He turns off response buffering for Claude Code's traffic and lets the pings pass along with every other event.